An in-house lawyer at a logistics company remembers that her employer settled a dispute with a driver some time ago, and she wonders whether Claude will take that history into account when she asks about a new contractor hire. The worker-classification skill in Anthropic's employment-legal plugin (claude-for-legal repository) tells Claude to load context first from this file:

```
~/.claude/plugins/config/claude-for-legal/employment-legal/CLAUDE.md
```

From it Claude reads the jurisdictional footprint (where the company has employees), any classification history or prior settlements noted there, the escalation table, and any house classification policy the team has recorded. A past settlement is therefore picked up from this file if it has been written into it. The skill also has Claude prepend a work-product header to its output, taken from the file's `## Outputs` section. That header differs by user role, which the file describes under `## Who's using this`.